A board-game rules referee loads a core rulebook and three expansions into its first request, marks each of the four for caching, and also asks for caching at the top level of the request. The Messages API answers with a 400 `thread_unsupported_request`.

The request includes `thread`, which turns on message threads, the beta (header `message-threads-2026-08-12`) that keeps a conversation on the server so that later requests stay small. A request with `thread` can carry at most 4 `cache_control` breakpoints, the markers that tell prompt caching where to cache. The top-level `cache_control` is one of them, so four marked rulebooks plus the top-level field make five.

Remove one marker. The error comes before the model runs, so no tokens were used. Choose the placement with care: breakpoints can't be moved or removed once sent, and any on the create request's `system` and `tools` count again on every continue request.